An empty list with status 200 counts as success when checking access to the beta Safety Cases API: the caller is able to list Safety Cases, and none were returned. This is true on Claude Platform, Claude Platform on AWS, and Claude Models on Google Cloud (Anthropic managed). The check is a list request to `/v1/compliance/review/cases`. On Claude Platform it uses the Console Admin API key held in `ANTHROPIC_ADMIN_KEY`, as in this Python SDK example:

```python
import os
import anthropic

client = anthropic.Anthropic(api_key=os.environ["ANTHROPIC_ADMIN_KEY"])
for case in client.beta.compliance.review.cases.list(limit=100):
    print(case.id)
```